**Keeping one section cached longer than another**

A developer may want a reference manual to stay in the Claude API prompt cache for an hour while a later working section gets only 5 minutes. Automatic caching is the wrong tool for setting lifetimes block by block; each block needs its own explicit `cache_control` marker, with `ttl: "1h"` on the long-lived one. The manual must also come first in the prompt, because no 5-minute entry may sit in front of a 1-hour entry. This arrangement is per-block TTL.

```json
{"type": "text", "text": "<manual>", "cache_control": {"type": "ephemeral", "ttl": "1h"}}
```